# The Anatomy of an MCP Client in Python

The Model Context Protocol (MCP) divides work between a server, which offers functionality such as tools, and a client, which lets an application reach that functionality. The MCP client is the component through which an application talks to an MCP server. It sits between the application's logic and the server like a bridge, so the rest of the code can use what the server offers without dealing with how the connection works underneath.

## Where the client lives

The word "server" can cause confusion here, because two different servers are involved. The application's own server contains the MCP client. The MCP server is a separate component. Messages travel in both directions between them: the client sends requests to the MCP server and receives results in return.

## Two layers

The Python client built in the Claude Academy course "Building with the Claude API" has two main parts, and only one of them is written by the developer.

| Part | Origin | Job |
|---|---|---|
| MCP Client | A custom class that the developer creates | Makes the session easier to use |
| Client Session | Part of the MCP Python SDK | Is the actual connection to the MCP server |

In the course project's `mcp_client.py`, these parts form a chain: the MCP Client class connects to the Client Session, and the Client Session connects to the separate MCP server.

## Why a wrapper exists

A Client Session cannot simply be abandoned when the application has finished with it. Its resources have to be cleaned up properly. This requirement is the reason for the outer layer: the custom MCP Client class wraps the session and performs the cleanup automatically, which keeps that duty out of the application code that uses the client.